**Q: What happens if I set a Claude task budget really low to squeeze costs?**

Two things can go wrong. First, there is a documented floor, and a task budget below it is rejected. Second, a very tight budget can produce refusal-like behavior. A task budget is a token budget that the model sees and paces itself against, so its size shapes how the work gets done.

Tightening also costs pass rate: in Anthropic's coding measurements that price grew as the budget shrank. A sounder starting point is the 99th percentile of per-task token spend measured without a budget, followed by tests up or down. Task budgets are a beta Claude API feature with a streaming requirement, and some current models lack them.